To debug ``unexpected `tool_use_id` found in `tool_result` blocks``, a 400 error for async tools in the Claude Messages API, take the result's `tool_use_id` and search `messages` for a `tool_use` block with that `id`.

- Found: the call's first result was final, so the call was never async. Drop the late result.
- Not found, wrong ID: correct the `tool_use_id`.
- Not found, a message thread contains the call: put the late result before any text in the continue request's first message.
- Not found, messages removed: restore the call and its results, or drop all its results.